Denying by default is the safe policy for code that handles approvals on behalf of an absent user. Consider an inventory agent in Claude Managed Agents that runs from a scheduled deployment (beta) and reaches a tool call needing permission. Since nobody streams a scheduled session, the call, whose event carries `evaluated_permission: ask`, stays paused for as long as no answer arrives. The developer writes a handler that replies with `user.tool_confirmation`, refusing the call unless the user has given a rule for it.